The MCP feature lifecycle policy sets how long the deprecated Dynamic Client Registration stays in the Model Context Protocol (MCP) specification. Dynamic Client Registration, the mechanism by which clients obtain OAuth client IDs without user interaction, was deprecated as of protocol version `2026-07-28`. Under the policy, it remains in the specification for at least twelve months after that revision's release before it becomes eligible for removal. New implementations should use Client ID Metadata Documents in its place.